**Is an outcome evaluation running or stuck?**

After `span.outcome_evaluation_start` appears on a Managed Agents session stream and before the matching `span.outcome_evaluation_end` arrives, a client may need to know whether the evaluation cycle is still active or has stalled. The beta Claude API answers this by sending a heartbeat periodically for as long as the cycle is underway. That heartbeat event has the type `BetaManagedAgentsSpanOutcomeEvaluationOngoingEvent`.